**Why an agent workshop asks for an email address**

EDGAR requires a contact identity on automated requests, so software that pulls SEC filings automatically has to supply one. Any real email address will do for this purpose. That address is one of three things to have ready before starting Anthropic's exercise on building a desk of SEC-filing agents. The other two are Node.js 22+ and an Anthropic API key that has Managed Agents access, obtained through Claude Console → Settings → API keys. Together they make up the requirements of the Research Desk workshop in anthropics/cwc-workshops.